A maintainer is tidying a Windows meeting project before handing it to a new team. He wants the settings file to appear in its own labelled folder in Visual Studio's project panel, so that newcomers spot it at once.

The zoom-meeting-sdk-windows skill, in the Zoom plugin of Anthropic's knowledge-work-plugins repository, does this for Zoom Meeting SDK for Windows projects through the `.vcxproj.filters` file. One item group declares a filter named "Config" with a `<UniqueIdentifier>` GUID, and a second assigns `config.json` to it:

```xml
<ItemGroup>
  <Filter Include="Config">
    <UniqueIdentifier>{GUID-HERE}</UniqueIdentifier>
  </Filter>
</ItemGroup>
<ItemGroup>
  <None Include="config.json">
    <Filter>Config</Filter>
  </None>
</ItemGroup>
```

He replaces the `GUID-HERE` placeholder with a GUID. The file then appears under a "Config" folder in Solution Explorer. The skill wants this so that developers can edit `config.json` there and never have to hunt for it in File Explorer.